An education officer at a development nonprofit wants daily lesson plans and coaching for thousands of teachers, without waiting years for an expert team to write them. He looks for someone who has done it.

One example is Rumi, whose makers are quoted on Anthropic's Claude for Nonprofits page. They say they built Rumi with Claude "so every teacher can have a coach in their pocket." By their account, turning a national curriculum into a year of daily lessons used to take expert teams years. Their agents now do it in a week and then coach teachers daily in their own language. They report that 95% of teachers rate the lesson plans as useful and that they support 16,000 teachers and 418,000 learners across 6 countries. They also say Rumi is open source so that others can use it.